A warehouse chatbot must consult live stock counts before promising delivery. Its developer had configured requests so the previous model was obliged to call the stock lookup function every time. On Claude Opus 5.6, those requests now fail with a 400 error.

The setting involved is `tool_choice`, spelled `toolChoice` in the Java and PHP SDKs and `ToolChoice` in C# and Go. Messages API requests to `claude-opus-5-6` must use type `auto`, which is the default, or `none`. Other types can return a 400 error. Developers arriving from Claude Opus 5, Claude Opus 4.8, Claude Opus 4.7, or Claude Sonnet 5, among others, lose the ability to force a tool call.

To get a tool call from Claude Opus 5.6, leave the type at `auto` and ask for the call in the prompt, for example: "Use the stock lookup tool to check availability before you answer."